On the train, Mateo tests his release-scheduling server from his Android phone. It asks for a launch date, but no accepted answer reaches the server.

His remote Model Context Protocol (MCP) server uses elicitation, a form or link request made during a tool call. On specification version 2026-07-28, cloud sessions in the Code tab of the Claude mobile apps show these requests to the person who owns the session and has it open, if the session runs on infrastructure that Anthropic manages. The form and time limits for Claude Code on the web apply. Mateo shouldn't expect `accept` there for a form with a `date`, `date-time`, or multi-select field, and should plan for `decline`, `cancel`, or no second call. In the Android app, a cloud session doesn't always show a form or link, so he should test at claude.ai/code.